**Q: I feel like I send about the same number of prompts in Claude Code as I did in the spring, but Claude does far more with each one. Is that a general pattern?**

Yes, it matches what Anthropic found. Its aggregate data on Claude Code usage from March to September 2026 showed the number of prompts per session holding steady. The change was in what happened after each prompt: Claude worked 3.3x longer on each one and made more than 40% more model calls per prompt. Interruptions went down too, with 68% fewer over the period. These are aggregate figures across Claude Code developers.